Analysts at a market research firm run claude.ai Research constantly, and the firm plans to pass Claude costs on to each practice group. The draft invoicing logic assumes that every cent lands on some project.

That assumption fails in Usage and Cost Analytics API reports by project and project tag, a beta for Claude Enterprise organizations with access to project tags. Some cost is listed under no project, shown as `null`. Examples include part of the cost of each claude.ai Research run, and most usage dating from before reporting by project was available to the organization.

Before any chargeback goes out, the developer needs a rule for that row, agreed with finance. One option is a shared overhead line. Dropping it would leave the practice groups' bills short of the total that an ungrouped request returns for the range.